**What order do deletes go in for a project with `is_coordinated: false`, chats or project first?**

Chats go first. A project whose `is_coordinated` is `false` is a classic project, and the Compliance API refuses to delete it while chats are attached. `DELETE /v1/compliance/apps/projects/{project_id}` returns a 409 with type `invalid_request_error` and a message like this:

```text
The "claude_proj_01KGp4eZNug9ri4kE35RSppq" project cannot be deleted as it has chats attached to it. Delete or detach all chats, and try deleting the project again.
```

To clear it, call `DELETE /v1/compliance/apps/chats/{claude_chat_id}` once for each attached chat, then send the project delete again. Projects in the new projects experience follow different rules and return a different 409 message, which is about sessions.